**Reacting to subagent startup, permission requests and notifications**

Three kinds of occurrence became available to hook callbacks in release 0.1.29 of the Python Claude Agent SDK. Code that responds when a subagent starts up works with `SubagentStartHookInput` and `SubagentStartHookSpecificOutput`, under the event `SubagentStart`. A permission request is typed by `PermissionRequestHookInput` and `PermissionRequestHookSpecificOutput`, and its event is `PermissionRequest`. For notification events, the types are `NotificationHookInput` and `NotificationHookSpecificOutput`, and the event to hook is `Notification`.